A contract developer finds the client's software listed in a lookup table with a rating beside it and wonders whether he can skip the research and start coding. In the Claude for Manufacturing plugin, the `custom-connector` skill's known-systems registry says no: "This table is a starting point, not an answer."

The registry assigns each system an access tier, but it never replaces the Tier 1 and Tier 2 search described in the skill's `access-ladder.md` file. If that search turns up a vendor or community MCP (Model Context Protocol) server, the finding outranks whatever tier the registry shows. So the developer runs the search first. Where a row is marked "Tier 2 seen", as the Epicor Kinetic row is, the note names a candidate to evaluate, not one to trust.